Claude Fable 5 showed "global reasoning" in Nate Schmidt's moon-landing test, in which models were told to build a rocket and land it on the moon in a space-flight simulator. The Cursor engineer drew the contrast in Anthropic's July 2026 customer story: "With Opus, it was doing local reasoning—thinking about what just happened and what's immediately about to happen," he said of Claude Opus. "With Fable it's global reasoning. It's thinking about the entire mission."